Porting code that creates an Enterprise Frontier Safeguards (EFS) workspace between Claude Platform SDKs means adjusting the capitalization of three Admin API fields. The customer-managed key is passed as `externalKeyId` in Java, as `externalKeyID` in PHP, and as `ExternalKeyID` in both Go and C#; all of these correspond to `external_key_id`. For the bucket, Go and C# write `SafeguardsStorage` and `TranscriptsStorage`, while PHP and Java write `safeguardsStorage` and `transcriptsStorage`. Their underlying names are `safeguards_storage` and `transcripts_storage`.